Sketching a backend for a pottery studio's booking assistant, a developer lists the lifecycle of each location's long-term agent notes: set up, look up, edit, browse, retire, erase. The question is how much of that needs custom code.

Claude Managed Agents covers the list. A memory store (beta) lets an agent carry information across sessions, and six operations manage the store itself: `create`, `retrieve`, `update`, `list`, `archive` and `delete`. Two of them can't be taken back. `archive` is one-way: the store becomes read-only and can't be attached to new sessions. `delete` is permanent and takes all memories and versions with it.

```python
client.beta.memory_stores.archive(store.id)
```

That Python call retires a location. Memory store requests use the `agent-memory-2026-07-22` beta header, except on Amazon Bedrock, which uses `managed-agents-2026-04-01`. Sending both on a Claude API memory store call returns a 400 error.